The memory tool has the status Available on Claude Models on Google Cloud (Google managed), on Claude Models on Google Cloud (Anthropic managed) and on Microsoft Foundry. For each of these three platforms the supporting API is the Messages API, and the coverage is all models. The tool works client-side: Claude requests operations on files under `/memories`, and the developer's application runs them and returns the results.